# A conversation about an editor assistant that asks too often

Two engineers are going over token usage for their coding assistant, which runs on Claude Sonnet 5.

**Priya:** The overnight agent takes one message and runs alone. The editor assistant goes back and forth with the user, and its numbers look different.

**Tom:** That can happen. Token usage and behavior can differ between an autonomous, asynchronous agent with a single user turn and an interactive, synchronous one with several.

**Priya:** What do we change in the editor?

**Tom:** Three things, if we want the most performance and token efficiency from Claude Sonnet 5. Set effort, the parameter that trades intelligence against token spend, to `xhigh` or `high`. Add something autonomous, like an auto mode. And require fewer interactions from the user.

**Priya:** With fewer turns, people have fewer chances to explain themselves.

**Tom:** So the first human turn has to carry the task, the intent and the relevant constraints. A clear, accurate description at the start can help maximize autonomy and intelligence, and it keeps down the extra tokens spent after user turns.

**Priya:** Today someone types "fix the export," then names the file, then mentions three messages later that the column order must stay.

**Tom:** An underspecified request fed in piece by piece like that tends to cost Claude Sonnet 5 token efficiency, and sometimes performance too.

**Priya:** Our review command has the model list bugs, and then another stage removes duplicates and ranks them. Does its prompt need anything?

**Tom:** One explicit statement. Because deduplication and ranking are separate, and the same would hold for a verification stage, we tell Claude Sonnet 5 that while it is finding bugs its job is coverage and not filtering.